**Amazon Bedrock, Google Cloud, and model gateways as inference providers**

Amazon Bedrock and Claude Models on Google Cloud (Google managed) can each answer the model calls of a self-hosted Claude Managed Agents server. In both cases, your organization's agreement with that cloud provider applies, and so do the data retention terms in it. If the calls go through a model gateway, the terms depend on the provider that the gateway sends them to. Separately, some models have data retention requirements that apply wherever the models are offered.